# How to act on connection and sign-in failures in Claude Code 2.1.273

Version 2.1.273 of Claude Code reworked a group of failure messages so that they name a cause or a next step. Match the symptom to the action.

1. **An MCP server drops in the middle of a session.** MCP servers supply tools to a session. When one disconnects and automatic reconnection gives up, 2.1.273 shows a notification that points at `/mcp`. Open that command.

2. **An MCP server's sign-in expires mid-session.** The improved error says how to re-authenticate, and the route is again `/mcp`.

3. **An SSL certificate or proxy connection error appears.** The in-session message names the error code and what to fix. For an untrusted corporate certificate authority (CA), the fix it names is `NODE_EXTRA_CA_CERTS`.

4. **A cloud session can't be created.** If the cause is a Claude login that expired or was revoked, the error tells you to run `/login`.

5. **`/autofix-pr` fails while looking up the pull request.** When `gh pr view` fails, read the text shown. It is gh's own error, such as a sign-in, SAML or rate limit problem, and it replaced a generic exit-code line.

6. **`/autofix-pr` can't set up GitHub webhook delivery.** The command says why, for example that no GitHub account is linked. Earlier it gave only a generic warning.

7. **An artifact publish loses its connection.** Artifacts are pages that Claude Code publishes to claude.ai. If the connection drops after the publish reached claude.ai, 2.1.273 re-sends it safely instead of failing or creating a duplicate version. The same release also let an artifact database update remove a single field without rewriting the whole document.